**Worked Example: A Morning Onboarding Check in Claude Tag**

A team keeps an onboarding tracker and discusses the same work in a channel. The two drift apart: someone writes that an item has slipped, while the tracker still shows it on time. The team wants Claude to catch this every weekday without being asked, so they create a Claude Tag routine, meaning a task that Claude runs on a schedule and posts in the channel.

One message sets it up:

```
@Claude every weekday at 9am, compare the onboarding tracker with what was said in this channel yesterday, and post only what needs attention: anything overdue, and anything the thread says has slipped that the tracker still shows on time. Name the owner, link the message, and suggest a next step. If nothing needs attention, post nothing.
```

Each part of a routine request is present:

| Part | Wording in the message |
|---|---|
| When (day and time) | every weekday at 9am |
| What to read | the onboarding tracker and yesterday's channel messages |
| What to look for | overdue items, and slips the tracker still shows on time |
| What to post, and its format | the owner's name, a link to the message, a suggested next step |
| Nothing to report | post nothing |

The comparison is possible because a routine runs with the tools connected to its channel. That lets Claude set one source against another, here the tracker against the conversation, and post only the items that need someone's attention.

The last sentence of the request governs quiet days. When nothing is overdue and nothing has slipped, the routine stays silent, so a post from it always tells the team there is something to look at.